**"In review" versus "Not reviewed"**

*Two skills in our Claude Enterprise organization won't run. One says In review, the other Not reviewed. They sound like the same thing to me. Should I just wait on both?*

They're different states of skill and plugin security scanning, and neither skill is usable right now. **In review** means the scan is still running. Scans usually take 1–2 minutes, and the skill can't be used yet.

**Not reviewed** means the scan couldn't finish. That skill shows a banner saying the scan didn't complete, and it can't be used. For this one, look at the banner: if it has a **Retry** button, select it to scan again.